**Verifying AWS federation with no Anthropic SDK code**

Claude API Workload Identity Federation can be tested from a shell inside the workload, for example an EC2 instance. One command fetches an STS-signed JSON Web Token, and `curl` submits it:

```bash
JWT=$(aws sts get-web-identity-token --region us-east-1 \
  --audience "https://api.anthropic.com" --signing-algorithm RS256 \
  --duration-seconds 300 --query WebIdentityToken --output text)

curl -sS https://api.anthropic.com/v1/oauth/token \
  -H "content-type: application/json" \
  -d @- <<JSON
{
  "grant_type": "urn:ietf:params:oauth:grant-type:jwt-bearer",
  "assertion": "$JWT",
  "federation_rule_id": "fdrl_...",
  "organization_id": "00000000-0000-0000-0000-000000000000",
  "service_account_id": "svac_...",
  "workspace_id": "wrkspc_..."
}
JSON
```

Inspecting the response shows whether the exchange succeeded. The token-producing half is the AWS CLI's `aws sts get-web-identity-token`.